Lindiwe tests a Windows meeting client and wants separate delay readings for camera, microphone and shared screen in her test output. In the Meeting SDK for Windows service quality example from the Zoom plugin in Anthropic's knowledge-work-plugins repository, `IStatisticSettingContext` has one query per stream: `QueryVideoStatisticInfo`, `QueryAudioStatisticInfo` and `QueryShareStatisticInfo`. Each fills an `ASVSessionStatisticInfo` struct passed to it. Below, `statsSettings` is the pointer returned by `GetStatisticSettings()` on an `ISettingService`.

```cpp
ASVSessionStatisticInfo videoInfo;
statsSettings->QueryVideoStatisticInfo(videoInfo);
std::cout << "Video latency: " << videoInfo.latency << "ms" << std::endl;
std::cout << "Video packet loss: " << videoInfo.packetLossAvg << "%" << std::endl;

ASVSessionStatisticInfo audioInfo;
statsSettings->QueryAudioStatisticInfo(audioInfo);

ASVSessionStatisticInfo shareInfo;
statsSettings->QueryShareStatisticInfo(shareInfo);
```

The example reads two fields. It prints `latency` in ms for video, audio and share, and it prints `packetLossAvg` as a percentage for video.